The Anthropic MCP connector API is what a developer on Claude Platform uses to give Claude access to a third-party remote MCP server. Such a server is deployed by an outside company and offers remote access to services and tools through the MCP protocol. The connector should be pointed only at servers the developer trusts, and each server's security practices and terms should be reviewed before the connection is made.